**A Zoom Team Chat example for enterprise integrations and workflows**

Teams connecting Zoom Team Chat to an Enterprise Resource Planning system can study a sample bot that integrates with the Oracle ERP API. The same bot sends cron-scheduled notifications, runs approval workflows and uses threaded conversations. For enterprise integrations and workflows, the Zoom plugin's Team Chat samples reference (in Anthropic's knowledge-work-plugins repository) recommends this application, zoom-erp-chatbot-sample, whose repository is github.com/zoom/zoom-erp-chatbot-sample.